# Comparing Three Setups in the pr-review-crew Tests

The authors of the pull request review crew in anthropics/claude-quickstarts measured their multi-agent reviewer against single Claude sessions. Their test set was 98 fresh pull requests from public Python projects. Of those, 58 contained a total of 73 known bugs.

Two judges were involved. Each project's own later tests decided whether a known bug had been fixed. Claude models graded the other real faults, meaning real bugs that were not on the authors' list. Every figure below is a mean over runs.

| Setup | Known bugs fixed, of 73 | Other real faults fixed | Dollars a pull request |
| :- | -: | -: | -: |
| Balanced (default) | 52.7 | 117.3 | 1.03 |
| The plain Fable session | 55.0 | 110.0 | 1.39 |
| The plain Opus session | 50.0 | 88.0 | 0.70 |

**Balanced against Opus.** On the known bugs, the authors describe the default crew as doing about as well as one Opus session, 52.7 against 50.0, while costing more, $1.03 against $0.70. The crew pulled ahead on the unlisted faults, where it fixed 117.3 and the Opus session fixed 88.0.

**Balanced against Fable.** The plain Fable session fixed a few more known bugs than the default, 55.0 against 52.7. It fixed fewer of the other faults, 110.0 against 117.3, and at $1.39 it was the most expensive of the three. The authors' stated reason for not making it the default is that Fable's model calls are kept at least 30 days.